Before heading into a long meeting, Elena wants to hand Claude a migration that will run remotely without stopping to ask her about each step, while still having something check its actions. The option she wants is visible but grayed out. A friend at another company doesn't see it at all.

The option is the **Auto** permission mode in Claude Code cloud sessions. In Auto, a classifier reviews Claude's actions instead of asking the user. On claude.ai/code it is chosen under **Permission mode** in the input box's **+** menu.

Elena's gray option means she should select a model that supports auto mode. Her friend's case has a different cause: Auto appears unless the organization has turned off auto mode, so that company has disabled it, leaving Accept edits and Plan.